**Getting more or fewer than five search matches**

A catalog may hold dozens of tools that fit a search, yet the Claude API hands back no more than 5 of them unless the search input says otherwise. Claude itself makes the adjustment, anywhere from a single result up to 10,000, when it calls the tool search tool on Claude 4.5 and later models. An input of `{"pattern": "weather", "limit": 10}` permits as many as ten matches. The field responsible is the optional integer `limit`.